**Q: I've picked the Claude admin API I want and sketched out the whole job. Anything I have to sort out before the program can make its first call?**

A credential. Managing a Claude organization from code happens in a fixed order: first get a credential, then use the API for the job. Admin API keys and tokens are that credential, and they apply to both Claude Console and Claude Enterprise organizations.

In a Claude Console organization, Console Admin API keys manage the whole organization, and only admins create them, so you may need to ask an admin. In a Claude Enterprise organization, an Enterprise Admin API key manages the organization through the APIs its scopes cover. Developer API keys have a different purpose, which is calling Claude.